**I figured agents only save developers time on writing code. Did Anthropic's 2026 State of AI Agents Report find anything different?**

It did. Organizations in the late-2025 survey by Anthropic and the research firm Material reported that AI agents freed up more time across the entire development lifecycle, and the figures were nearly level from stage to stage. Code generation stood at 59%, and documentation, testing and review each stood at 59% as well. Planning and ideation came in one point lower, at 58%. Code generation therefore tied with three other activities in The 2026 State of AI Agents Report. All of these are figures that the organizations reported themselves.